More than 12,000 employees using Claude across product, technology, and sales is the adoption level reported in a customer case study published on claude.com. The count is given as monthly active users of Claude Enterprise. It belongs to PayPal, the digital payments company, and it supplies the study's title, "Scaling AI for over 12K employees."